Finance has asked Marcus, an engineering director, whether the money spent on Claude Code is paying off. So far he has a spreadsheet, updated by hand, and a few anecdotes from his leads.

The Claude Code ROI Measurement Guide is built for this question. It is a repository at https://github.com/anthropics/claude-code-monitoring-guide that explains how to measure return on investment for Claude Code, covering telemetry setup, cost analysis, productivity metrics and automated reporting.

Marcus's team doesn't have to assemble the stack from nothing. The repository supplies Docker Compose configurations that are ready to use, along with Prometheus and OpenTelemetry setups. It also includes templates for generating productivity reports that integrate with tools like Linear, which gives him a starting point for replacing the manual spreadsheet.